On his second day, an intern on a support tools team sends a hand-made test request to the team's Zoom chatbot server and gets an error back. He assumes that he has broken something. This is what he ran, with `WEBHOOK_BASE_URL` set to `http://YOUR_DEV_HOST:4000` for his own host:

```bash
curl -X POST "$WEBHOOK_BASE_URL/webhook" \
  -H "Content-Type: application/json" \
  -d '{"event":"test"}'
```

The response was "Invalid webhook signature". According to the Team Chat webhook guide in the Zoom plugin for Claude, that is the correct result, because a manual curl POST is expected to fail signature verification. Webhooks, the POST requests that Zoom sends when events occur, include the headers `x-zm-signature` and `x-zm-request-timestamp`, which the server uses to reject fake requests. The curl command sets only `Content-Type`. The intern has nothing to fix.